**The rulebook and its two shapes**

The rulebook, in Anthropic's process for code migrations with Claude Code, is the guide for how code gets translated. Its exact shape depends on architectural decisions made at the start, chiefly whether the new code follows the same structure as the old or is completely redesigned. When structure is preserved, as in Jarred Sumner's Zig-to-Rust port of Bun, the rulebook is primarily lookup tables that translate types and idioms between languages, and it points to the gap inventory for harder-to-translate components. When the code is redesigned, as in Mike Krieger's Python-to-TypeScript port, it is a design document.